Zero Data Retention (ZDR) on Claude Platform on AWS is opt-in. It follows the same policy as the first-party Claude API, which means an organization requests it through its Anthropic account representative. Teams migrating production workloads from Amazon Bedrock that depend on data-retention guarantees should confirm two points first: that ZDR is enabled for the organization, and that it applies to the models those workloads use.